**Q: Why the fuss over a "ready to close" certification in the closing-checklist skill? Isn't it only a summary?**

The closing-checklist skill, in Anthropic's claude-for-legal corporate-legal plugin, treats it as more than a summary. In the message it has Claude show to non-lawyer users, the skill says that certifying that closing conditions have been satisfied, or producing a closing memo asserting this, "has legal consequences — it's the signal that drives funds flow and post-closing obligations." For that reason, a user whose role is Non-lawyer is asked whether an attorney has reviewed the matter, and the final certification requires an explicit yes. Ordinary status tracking does not go through this check.